Marta runs the platform team at a logistics company. A pilot project has ended, and the space her organization set up for it is still sitting among the active ones. So far she has only told colleagues in chat to stop using it, and she wants a script to retire it properly.

The Claude API has an endpoint for this, Archive Workspace, which archives a Workspace in an organization. It uses the POST method, and the ID of the Workspace goes into the URL just before `/archive`:

```
POST /v1/organizations/workspaces/{workspace_id}/archive
```

Marta's script substitutes the pilot's Workspace ID for `{workspace_id}` and sends the request. A successful call answers with the Workspace object, which her script can log.